The address mix-up in Microsoft Entra ID is fixed and fully synced, yet marketers at a consumer brand are now told that there are no seats left. The workspace owner counts far fewer active colleagues than the contract covers.

Ghost accounts are a possible cause. These are the accounts originally provisioned with the incorrect email during an SSO/SCIM email mismatch, in which SCIM provisioning and single sign-on gave Claude different addresses. They may still exist in the organization, holding seats that can never be used. If they occupy all contracted seats, new logins fail with an out-of-seats error even after the mapping is fixed.

The owner should contact Claude Support to deprovision them. Afterward, people with the corrected email may need to be re-invited or re-provisioned. This applies to Claude Enterprise plans and Console organizations using SCIM provisioning, not Team plans.